**Capacity planning and cost review, same meeting. For each Claude option on Google Cloud, who's behind the limits and how is usage billed?**

The answers differ by offering.

On Claude Models on Google Cloud (Anthropic managed), Anthropic manages the rate limits, and billing runs through Google Cloud Marketplace.

On Claude Models on Google Cloud (Google managed), Google Cloud manages the rate limits, and Google Cloud bills the usage as Agent Platform usage.

For the cost review, note that charges from both offerings appear on your Google Cloud bill, so the bill is the shared destination while the billing path differs. For capacity planning, the fact that a charge shows up on a Google Cloud bill doesn't tell you who manages the limits; the offering does.